A developer who has spent years writing Go opens her first pull request against Anthropic's Rust SDK and wonders how much of its design guidance she must relearn for a new language. The CLAUDE.md file in the anthropics/anthropic-sdk-rust repository, written for human and AI contributors, answers part of this under the heading "Rules every client library shares". Those rules concern the design of a client library and don't depend on the programming language. They cover matters such as public API and compatibility, options, and requests and responses.

One term has a fixed meaning in these rules. A "helper" is hand-written public code built on the generated client. When a rule says that a helper never changes a list the caller passed, it refers to that hand-written layer on top of the generated code.